Before an iOS app built on Zoom's Meeting SDK sets any meeting transition in motion, its delegates should already be registered. Registration comes first and the transition second, whether the app is joining as an attendee or starting as a host. The rule is listed among the guardrails of the iOS Join/Start Pattern in the Zoom plugin for Claude, under `partner-built/zoom-plugin` in anthropics/knowledge-work-plugins.